Was it a timeout, another problem reaching your AI security server, or a fault at Anthropic? When Inference hooks in a Claude Enterprise organization let a request through because no verdict could be obtained, with **Enforce verdicts** on and **Mode** at **Allow the request**, the Activity Feed record answers that question. A timeout shows as `endpoint_timeout`. Any other trouble calling the server shows as `endpoint_error`. A failure on Anthropic's side is labeled `internal_error`.